Before rolling out an app built on Zoom's Electron Meeting SDK, a developer should check the Electron version against official current compatibility guidance and regard the version text in the sample README as inconsistent. The reason is that the package README points two ways, naming Electron `33.0.0` for installation while ruling out Electron 10 or above for the sample app. This advice comes from "Deprecated and Contradictions", a troubleshooting page in the Zoom plugin for Claude.